**Why some requests can finish after a Message Batch is canceled**

Asking the Claude API to cancel a Message Batch (a batch of Message creation requests) does not necessarily halt every request in it at once. Requests that are already in progress and cannot be interrupted may be completed by the system first, and the cancellation is finalized after that. This interval begins with the cancel call:

```
POST /v1/messages/batches/{message_batch_id}/cancel
```

From the moment cancellation is initiated, the batch is in the state named `canceling`.